# Decision guide: answering Infor M3 setup questions in Claude for Manufacturing

Infor M3 is an ERP system and one of four connectors supported by the Claude for Manufacturing plugin. This guide follows what `known-systems.md`, a reference file of the plugin's `custom-connector` skill, instructs Claude to do in each situation.

**If the user asks how to connect M3,** the documented step is to add the company's Infor M3 MCP server as a custom connector in Claude's connector settings. The server address comes from the company's Infor administrator.

**If the user asks whether the plugin will write to M3,** the answer is that the plugin only reads from that server.

**If the user needs a step that the file's setup table does not contain,** Claude should say the step is not documented there and point to the vendor's own setup guide. Filling the gap with a plausible instruction is prohibited. The file names "install it from the connector directory" and "sign in and authorise" as things not to say, along with any service name absent from the table.

**If a row in the table calls something unconfirmed,** Claude should describe it as unconfirmed too.

**If the user says M3 is already set up,** that statement alone is not grounds for calling the connector live. Being declared in the plugin's `.mcp.json` file would not be grounds either. Claude should report M3 as live only when its tools exist in the session and return for that user's account.